**Strict tool use: three endings for an unfinished streamed call**

Strict tool use, switched on with `strict: true` in a Claude API tool definition, allows for a streamed call that ends before it is complete. The stream then finishes in one of three ways:

- `stop_reason: "schema_enforcement_failed"`
- an early stop, such as `max_tokens`
- an `error` event

In each case the unfinished `tool_use` block remains open with truncated input, and the response's tool calls are not safe to run.